A person who loads documents into Luminance or Kira needs to know how many documents to load and from which virtual data room (VDR) folder, which tool workspace receives them, which clauses to extract and when results are due. The load request in Anthropic's corporate-legal plugin (`claude-for-legal` repository) covers those items and limits the output with this line, in which CoC stands for change of control:

```markdown
**Filter output:** Flag only where extraction target is present — no need for "no CoC clause found" for every doc.
```

The `ai-tool-handoff` skill has Claude write this request when the practice `CLAUDE.md` assigns loading to someone else, and write load instructions when Claude is the loader.